**Q: I've run plenty of multi-cluster Helm deployments, and my habit is separate credentials everywhere. For one Claude Enterprise MCP tunnel across clusters, should each cluster get a separate CA too?**

For certificate authorities (CAs), the best practice goes against that habit: share your own CA between the clusters. A tunnel holds at most two CAs, and each install of the tunnel stack that uses a setup token adds one. Separate CAs on two clusters would use up the limit, whereas a shared CA keeps room for a CA replacement. On Helm, your own CA is held in a Secret such as `tunnel-ca`.

Your habit does fit connect tokens. Give each install its own, so that revoking one keeps the other installs connected.